**Q: The text in the Claude Code panel in VS Code is too small for me. Can I change the font, and do I have to reload the window every time?**

Use the `chat.fontSize` and `chat.fontFamily` settings, with no reload needed. Claude Code 2.0.35, released on November 6, 2025, improved the VS Code extension so that it respects both settings throughout its entire UI. The same update made font changes apply immediately. For larger text, raise `chat.fontSize`, and for a different typeface, change `chat.fontFamily`. If a font change only shows in parts of the panel or seems to wait for a reload, check whether you are running a version older than 2.0.35.